**A readable timeline for permit reviews**

A city's permit office wants log lines such as "entered Check zoning" while an agent reviews building applications. The developer sees only IDs on the stage events and pairs them by arrival order.

In Claude Managed Agents (beta), a phase is a named stage of a workflow run, the execution of an agent-written program. `workflow_run.phase_started` and `workflow_run.phase_ended` both carry `workflow_run_phase_id` but no name. Find the name in the `phases` of `workflow_run.created`. The end event's `phase_started_id` is the `id` of the start event it closes. In Python, with events parsed as JSON:

```python
names = {p["id"]: p["name"] for p in created["phases"]}
start = starts[ended["phase_started_id"]]  # start events stored by their "id"
label = names.get(ended["workflow_run_phase_id"], "Unlisted phase")
```

Log "left," not "finished." The run's end also closes a phase that is still open, and the end event doesn't say whether the phase's work completed.